A warehouse-robotics vendor has a Claude-based troubleshooting helper and a scored test for it. Planning cost experiments, the engineer lists "reuse of the repeated prompt: on or off" next to model and effort as one more option to try.

In an eval-driven cost-reduction search, prompt caching does not belong in that list. It is configuration that has to be working before the search begins, because its health gates the accuracy of every cost measurement that follows. Its dominant failure mode is silent invalidation: the cache stops being read and the cost figures change without anything announcing it. The engineer should therefore confirm up front that cache breakpoints are set, that the cached prefix has no dynamic content, and that `cache_read_input_tokens` is nonzero in responses, then repeat that check after each model or effort decision.